After creating a memory in a Claude API memory store (beta), an application may find `content` set to `null` in the response even though it sent text. Create operations, like list and update operations, leave the text out by default, and only retrieve operations include it by default. The setting behind this is the `view` query parameter, whose values are `"basic"` (no content) and `"full"` (content included). It covers both `memory` and `memory_version` objects. To get the text back on creation:

```
POST /v1/memory_stores/{memory_store_id}/memories?view=full
```